**Q: An Anthropic Education Report talks about "AI fluency behaviors." Is there a cheat sheet that lists them all? I'd like things I can actually try at my desk on Monday.**

There is. The Claude Academy tutorial "The 4 Ds of AI Fluency — Behavioral Indicators" gives the full list of AI fluency behaviors cited in the Anthropic Education Report. It works as a quick reference: it shows what each behavior looks like and sets specific tactics beside it that you can try in day-to-day work.

The "4 Ds" in the title are Delegation, Description, Discernment, and Diligence, the four parts of the AI Fluency framework. You will find the tutorial under "Start here" in the "Collaborating with AI" collection.